**Q: Three Compliance API paths start with `/v1/compliance/apps/sessions/local`. Which does what, and do I need a new key?**

A: They cover Cowork and Claude Code sessions that run on your users' machines:

```
GET /v1/compliance/apps/sessions/local
GET /v1/compliance/apps/sessions/local/{session_id}
GET /v1/compliance/apps/sessions/local/{session_id}/messages
```

The first lists sessions across your organization, the second retrieves one session's metadata, and the third returns that session's transcript. No new key is needed: all three use your existing Compliance Access Key with the `read:compliance_user_data` scope. The Claude Compliance API began returning these transcripts on August 11, 2026, in beta for Claude Enterprise organizations. On August 26, 2026, the session endpoints left beta for Cowork and Claude Code sessions.